**"Reference: Custom Tool Loop" and async tools**

"Reference: Custom Tool Loop" is the sample loop for answering custom tool calls in Claude Managed Agents, provided for Python and TypeScript. It works with sessions that have async tools enabled. What it lacks is a record of the calls it has started and of their results. Since several idle events can list the same call, add such a record unless the tools are safe to repeat.